# Reference: Tools in the Supersei CRM Connector

Supersei CRM is listed in the Claude marketplace on claude.com as a connector for running the Supersei sales CRM through a conversation with Claude. Its stated range is leads, calls, WhatsApp, meetings, campaigns, reports and workspace setup. A tool is a named action that the connector makes available to Claude. The listed tools include those below, grouped here by subject.

## Leads, tasks, meetings and campaigns

```
create_lead
assign_lead
change_lead_stage
add_lead_flags
add_note
bulk_delete_leads
bulk_enroll_in_sequence
complete_task
cancel_task
cancel_meeting
create_email_campaign
cancel_campaign
create_custom_field
create_company
```

## Organisation, billing and other tools

```
create_organisation
change_organisation_plan
change_organisation_admin_email
create_billing_checkout
cancel_subscription
create_coupon
create_order
add_product_feature
add_knowledge
add_ticket_comment
```

The second group shows that the connector reaches past the sales pipeline. Its names refer to organisations, plans, subscriptions, coupons, orders, product features, knowledge and tickets, whereas the first group concerns the records and activities of everyday selling.

## Deletion and the record of changes

These names describe actions that alter data, and one of them, `bulk_delete_leads`, refers to deleting leads in bulk. The listing gives three rules that bear on this. A delete made through the connector is a two-step process. Leads that are deleted are sent to a recycle bin. Each change shows up on the lead timeline, the lead's history in Supersei, with the user's name attached.